**Permission boundaries in cross-session messaging**

Permission boundaries in Claude Code cross-session messaging stay per-session. Claude is instructed never to ask another session for an action that was denied or blocked in its own session, or that its own permission settings would block, and to route that work back to you instead. On the receiving side, that session's own permission prompts and rules still apply to anything the message asks for. The feature requires Claude Code v2.1.224 or later on macOS and Linux, or v2.1.234 or later on native Windows.